**`ReadMcpResourceDirTool` output**

`ReadMcpResourceDirTool` is the TypeScript Agent SDK tool that lists an MCP (Model Context Protocol) directory resource, and its output type is `ReadMcpResourceDirOutput`. The `resources` array holds the directory's direct children, each with `uri`, `name` and an optional `mimeType`. A child that is a subdirectory has the mimeType `"inode/directory"`. If the server couldn't list the directory, `error` carries a human-readable message.

```typescript
type ReadMcpResourceDirOutput = {
  resources: Array<{
    uri: string;
    name: string;
    mimeType?: string;
  }>;
  leftOut?: number;
  error?: string;
};
```